**Is this machine's CLI new enough to sync agent files?**

A laptop or CI runner may carry an Anthropic CLI that was installed a while ago. If its release predates 2.18.0, syncing Managed Agents definitions with `ant apply` can fail, because those earlier releases can refuse some agents and deployments. To rule this out before depending on the sync, print the installed release number and confirm that it is 2.18.0 or higher. The command that prints it is `ant --version`.